Bug reports reach a support lead's team channel day and night. The handling is always the same: triage, fix, reply. She wants it to happen without anyone typing a request each time.

The summary of the Claude Code article "Loop engineering: Getting started with loops" names this a proactive loop, suited to recurring, well-defined work. You hand off the prompt itself. It draws on custom verification skills, `/goal`, `/loop` and `/schedule` together, plus dynamic workflows, which orchestrate agents. The article marks `/schedule` and dynamic workflows as research preview, and offers this example:

```
/schedule every hour: check #project-feedback for bug reports. /goal: don't stop until every report found this run is triaged, actioned, and responded to. When fixing a bug, use a workflow to explore three solutions in parallel worktrees and have a judge adversarially review them.
```

The routine runs until she turns it off.